**Q: On Bedrock there's no workspace concept. What is a fallback credit token tied to there?**

Your caller identity. Fallback credit is the beta Claude Messages API feature (`fallback-credit-2026-07-01`) in which a refusal returns a token that makes a retry on another model cheaper. Amazon Bedrock, including Amazon Bedrock (bedrock-runtime), has no workspaces, so the token is bound to the identity that made the call.

Claude Models on Google Cloud (Google managed) works the same way: it has no workspaces either, and the token is attached to the caller identity. Keep that binding in mind if different parts of your system call Claude under different identities, and send the retry under the identity that received the refusal.